**Where does batching live in Anthropic's TypeScript SDK? I also want the raw URL so I can recognize the calls in my request logs.**

Over HTTP, the Claude Message Batches API is `POST /v1/messages/batches`. In the TypeScript SDK it sits under the messages namespace, as `client.messages.batches`, on an ordinary client:

```typescript
import Anthropic from "@anthropic-ai/sdk";

const client = new Anthropic();
```

Four methods cover a batch's life. `create` submits the requests, `retrieve` fetches the batch so you can check its status, `results` gives you the outcome of each request, and `cancel` cancels the batch. Written in full, they are `client.messages.batches.create`, `client.messages.batches.retrieve`, `client.messages.batches.results` and `client.messages.batches.cancel`.